The prospect-intake skill in Anthropic's Claude for Financial Advisors plugin has Claude offer a way to save the CRM choice once an advisor with two CRMs names the book of record. The advisor pastes "For new prospects, treat [CRM] as the book of record. Don't ask me to choose again." into Settings → General → Instructions for Claude. The skill notes that Claude can't write those settings, so it must never offer to save the choice itself or say that it has.